**Which result holds the real total**

Oskar's CI job records what each automated code review cost. Some runs log a number that seems too low, because he stops at the first one he sees. A crashed run once logged zero.

A Claude Agent SDK `query()` call can yield more than one result message, each carrying the call's running total. In single message input mode, for example, background work can add a further result. Success and error results both carry `total_cost_usd`, though the final result of a session crash may carry it zeroed. The value to keep is the last nonzero one, shown here in TypeScript:

```typescript
import { query } from "@anthropic-ai/claude-agent-sdk";

let cost = 0;
try {
  for await (const message of query({ prompt: "Summarize this project" })) {
    if (message.type === "result" && message.total_cost_usd > 0) {
      cost = message.total_cost_usd;
    }
  }
} catch (error) {
  console.error(`Session ended with an error: ${error}`);
}
console.log(`Estimated cost: $${cost}`);
```

The logged figure is a client-side estimate.